Extended thinking, in Claude Managed Agents, is reserved for agents that run on a Claude 4.5 model. In this mode Claude thinks against a budget of tokens. Managed Agents fixes the size of that budget, and the developer has no control that makes it larger or smaller. The Messages API differs here: a request with thinking `type` `"enabled"`, which is deprecated, must supply its own `budget_tokens`. An agent has no `thinking` field in which such a value could go.